**The `forwardSubagentText` option**

`forwardSubagentText` is an option in the Claude Agent SDK for TypeScript that streams subagent text deltas to SDK consumers. A text delta is an incremental piece of text, so the consuming application receives a subagent's writing in pieces as a stream. Version 0.2.119 added the option.